NumbersGame MCP, which connects QuickBooks Online and Xero to Claude, lists its tools by name in the Claude marketplace. Three of them concern bank transactions: `approve_bank_transactions`, `book_bank_transaction` and `bulk_book_bank_transactions`. Two further bulk tools are `bulk_assign_classification` and `bulk_create_transactions`. The list also contains a tool named `complete_report_run`. These are the named operations through which Claude works with the connected books.